`ghe_configuration_created`, `ghe_configuration_updated` and `ghe_configuration_deleted` are Compliance API activity types for an admin creating, updating or deleting a GHE configuration. `ghe_user_connected` records a user connecting to a GHE instance, and `ghe_user_disconnected` records a user disconnecting from one. `ghe_webhook_signature_invalid` means webhook signature validation failed. The `activity_types[]` filter of `GET /v1/compliance/activities` accepts all six values.